`audience`, `oid` and `azp` determine which v2.0 Microsoft Entra tokens an Anthropic federation rule accepts for the Claude API. The rule's `audience` field is always required and must equal the token's `aud` exactly: the `<APP_ID>` GUID, which is the client ID of the audience app registration. Matching `oid`, the managed identity's object ID, authorizes one specific identity and is the default. Matching `azp`, the caller's client ID, authorizes every workload that shares one app registration. For a managed identity, `azp` is unique to it and therefore equivalent to `oid`.